**What the Claude Free plan includes for artifacts**

People on Claude's Free plan can create artifacts in a chat. An artifact is anything Claude makes that you would put in front of someone, from a document or code snippet to an image, flowchart, dashboard, or small interactive tool. It appears in its own window beside the conversation and can be edited, revisited, and shared. On Free, as on Pro, Max, and Ultra, Cloud code execution and file creation (Create and edit files in the updated Settings layout) has to be on in Settings > Capabilities.

| Capability | Free | Other plans |
|---|---|---|
| Docs, Slides, and Design templates | Yes, on by default | All plans |
| Build on a published legacy artifact | Yes | Pro, Max, Ultra |
| Connect your apps to an artifact | No | Pro, Max, Ultra, Team, Enterprise |
| Store data in an artifact | No | Pro, Max, Ultra, Team, Enterprise |

The Docs, Slides, and Design templates are on by default everywhere, with one scheduling difference. On Enterprise plans they turn on by default on October 15, 2026, though owners may switch them on sooner.

Building on a published artifact applies to legacy artifacts, those made in a chat before September 16, 2026, that someone published from a chat. Click "Copy" on the published artifact, paste the code into a new chat, and tell Claude what to change. The result is a separate version that leaves the original untouched. Since the pasted code and content come from someone else, limit this to people you trust and handle it like a file from an unknown sender.

A project whose artifact must store data or connect to your apps needs one of the five other plans.